# Exercises with solutions: picking the right context tool on the Claude API

Terms used below: *compaction* replaces older turns with a summary that Claude writes on the server. It comes in two beta forms, *on demand* (you request it) and *at a token threshold* (the API starts it at a trigger you set).

**Exercise 1.** A log-analysis agent piles up bulky tool results that stop being useful after a few steps. You want them cleared by rule, with no summary. Which feature applies?

*Solution.* Context editing. It removes old tool results or old thinking blocks according to rules. Compaction would summarize the turns instead.

**Exercise 2.** An application on a model with preserved thinking uses threshold compaction, pauses after it, and reinserts the last turns. What should happen to the thinking blocks in those turns?

*Solution.* They do not carry over. Either strip them in your code, or set `prefix_mismatch_behavior: "drop_block"` and the API drops them.

**Exercise 3.** App A uses compaction on demand, sends thinking blocks back on a model with preserved thinking, and waits while the whole conversation is summarized. App B is identical but compacts in the background, letting work continue until the summary arrives. Which app has to learn the conditions that keep thinking valid?

*Solution.* App B only. The topic applies when thinking blocks go back on such a model and the app also keeps recent turns or compacts in the background. App A does neither.

**Exercise 4.** A colleague proposes compaction on demand for a feature that uses message threads. Respond.

*Solution.* The combination isn't available. Message threads come under compaction at a token threshold.